MCP requests enter your private network from Anthropic through an MCP tunnel on Claude Platform (research preview), yet your firewall observes nothing but egress on port 7844. Both hold because connection direction and request direction point opposite ways. cloudflared, running on your side, opens the link to Cloudflare's edge servers, and Anthropic's requests ride inward on that already open link. The phrase "outbound-only" names the direction of the connection alone.